**Does Claude Code do anything to save tokens by itself, or is it all on me?**

*I'm new to this and worried that long conversations will cost a fortune unless I manage everything by hand.*

Some of it is handled for you. Token costs in Claude Code follow context size: the more context Claude has to process, the more tokens you consume. Two optimizations work automatically:

- **Prompt caching** lowers the cost of content that repeats, such as system prompts.
- **Auto-compaction** summarizes the conversation history once it approaches the auto-compact window, the threshold at which Claude Code condenses older history to free space.

Because cost still tracks how much context is in play, you can lower per-message costs further by keeping the context small yourself, for example by running `/clear` between unrelated tasks.